Both `betaZodTool()` and `betaTool()` accept a single object argument with the same four fields: `name`, `description`, `inputSchema`, and `run`. These Anthropic TypeScript SDK helpers define tools for the beta tool runner, which runs them when Claude asks. Only the form of `inputSchema` changes: a Zod schema for the first (Zod 3.25.0 or higher), a JSON Schema object for the second, whose input is not validated at runtime.

```typescript
// betaZodTool()
inputSchema: z.object({
  location: z.string().describe("The city and state, e.g. San Francisco, CA")
})

// betaTool()
inputSchema: {
  type: "object",
  properties: { a: { type: "number" }, b: { type: "number" } },
  required: ["a", "b"]
}
```